The Google Play Store app is where Claude for Android gets updated manually. For this task, the Claude Help Center gives steps that follow Google's own instructions, beginning with opening the Play Store app and ending with a tap on "Update" beside Claude for Android. A manual update may be needed if the latest features aren't visible in the Claude app.